# Design note: an adoption dashboard that accounts for Chat and Cowork unified

**Context.** Chat and Cowork unified adds Cowork's features to claude.ai chat. The Claude Enterprise Analytics API files most of its activity under `chat_cowork_unified` instead of `chat` or `cowork`, so a dashboard with only chat and Cowork panels misses it.

**Fields to read.** For user activity and for skill, connector, and plugin usage, the data sits in the `chat_cowork_unified_metrics` object. Activity summaries expose three counts:

- `chat_cowork_unified_daily_active_user_count`
- `chat_cowork_unified_weekly_active_user_count`
- `chat_cowork_unified_monthly_active_user_count`

Any cost panel that filters by product must put `chat_cowork_unified` in `products[]`, or the report excludes this usage.

**Decision 1: show three series side by side.** As people adopt the unified experience, their new usage shifts from the chat and Cowork lines to the unified line. Days before adoption are not relabeled. Organization-wide token usage, cost, and overall active users stay as they would have been.

**Decision 2: never add per-product active users to get a headcount.** One person can be counted in the unified figures and also in chat or Cowork. Some activity, voice mode for example, can still be reported under chat or Cowork, and a weekly or monthly window may hold both kinds of activity on different days. The headline tile uses the overall active user count.

**Decision 3: make no assumptions about transition days.** On the day a user starts, and on the day the feature is turned off for them, activity can be divided between products in a way that is not guaranteed.

**Decision 4: hide the unified panel when its fields are absent.** Other per-product metric objects are always returned, with zero counts for unused products. The unified fields are omitted on deployments that do not offer Chat and Cowork unified.